**Just checking: my hook should point to its settings file with a relative path, not the full path on my machine?**

Correct. The plugin-dev toolkit's plugin-settings reference lists hardcoded paths as an anti-pattern for Claude Code plugins. A script should name its settings file by a relative path instead of an absolute path inside one particular user's home directory:

```bash
# BAD
FILE="/Users/alice/.claude/my-plugin.local.md"

# GOOD
FILE=".claude/my-plugin.local.md"
```

A second anti-pattern in the same list concerns unquoted shell variables. The reference says to wrap variables in double quotes when using them, so a script should write `echo "$VALUE"` and avoid `echo $VALUE`.